The parsing-techniques reference of the plugin-settings skill closes with a complete example bash script. Plugin-settings is one of the skills in Anthropic's plugin-dev toolkit for building Claude Code plugins, kept in the GitHub repository anthropics/claude-plugins-official. The script reads a `.claude/plugin-name.local.md` settings file, which is a markdown file with YAML frontmatter at the top. According to the reference, the script "provides robust settings handling with defaults, validation, and error recovery."